**Choosing, viewing, and disconnecting Claude Science machines**

Each new Claude Science chat starts with Claude proposing the remote machine from last time. You can approve it with **Allow** or bring in another through **Add compute**. To review every machine on your list, or to learn how to cut one off from all your chats, visit claude.ai/science and open **Remote compute**.